A greenhouse-monitoring product lets its agent ask for sensor readings. Sometimes the sensor lookup throws, sometimes it returns an empty string, and in both cases the developer's code sends nothing back.

Claude Managed Agents (beta) takes a custom tool's output, meaning the output of a tool that the client runs, as a `user.custom_tool_result` event. The TypeScript reference loop (SDK 1.19.0 or later) answers in both awkward cases:

```typescript
let text: string;
let isError = false;
try {
  text = await callTool(call.name, call.input, signal);
} catch (error) {
  text = `Tool failed: ${error}`;
  isError = true;
}
await client.beta.sessions.events.send(session.id, {
  events: [{
    type: "user.custom_tool_result",
    custom_tool_use_id: call.id,
    content: [{ type: "text", text: text || "(no output)" }],
    is_error: isError
  }]
}, { signal });
```

`callTool` is the developer's own function, `call` is the tool use event and `signal` is an `AbortSignal`. An exception becomes `Tool failed: ...` with `is_error: true`, and empty text becomes `"(no output)"`.